**How to set up the Zoom plugin and find its cobrowse reconnection example**

These steps apply to the partner-built Zoom plugin for Claude, published in Anthropic's `knowledge-work-plugins` GitHub repository under `partner-built/zoom-plugin`.

1. Install the directory as a local Claude plugin. The plugin manifest is `.claude-plugin/plugin.json`, and `.mcp.json` defines the bundled Zoom MCP connectors.

2. Before using the bundled MCP servers, export bearer tokens for the Zoom surfaces that you want Claude to use:

```bash
export ZOOM_MCP_ACCESS_TOKEN="your_zoom_user_oauth_access_token"
export ZOOM_DOCS_MCP_ACCESS_TOKEN="your_zoom_docs_mcp_access_token"
export ZOOM_WHITEBOARD_MCP_ACCESS_TOKEN="your_zoom_user_oauth_access_token"
```

3. Pick a slash workflow if one matches your task. These workflows are implemented as skills under `skills/`. The `/start` workflow takes a Zoom app idea and routes it to the right product and build path, `/setup-zoom-oauth` helps choose the auth model, scopes and redirect flow, and `/debug-zoom` triages a broken Zoom integration.

4. For reconnection work, open the `cobrowse-sdk` skill's Auto-Reconnection example at `skills/cobrowse-sdk/examples/auto-reconnection.md` inside the plugin directory.

5. Follow what that example asks for. It says to implement reconnection handlers, that is, code that restores a lost connection, and it names two cases for them: transient network interruptions and refresh scenarios.

6. Continue to the two references that the Auto-Reconnection example lists, "Get Started" and "Features (official)". The example states the goal in one sentence and includes no handler code of its own.